**The Greenhouse plugin for Claude**

The Greenhouse plugin is listed in the Claude marketplace on claude.com, where it is added with an "Add to Claude" button. It runs recruiter workflows on a user's own Greenhouse data. Its listing names these workflows: a daily brief, the week's interviews, candidate status, debriefs with confirm-first notes and stage moves, pipeline and source reviews, draft scorecards written from the user's own notes, and an access check. "Confirm-first" means that a note or stage move is recorded only once the user has agreed to it. Most of the workflows are shown as a page.

The work is packaged as skills, each a named unit with one job. Under "What's included", the listing shows brand, candidate-debrief, candidate-status, configure, daily-brief and interview-week. Five of these deal with setup or with recruiting tasks. The remaining one, brand, deals with appearance.

Brand gives the Greenhouse look to anything shown beyond plain prose. The listing's examples are markdown tables, SVG and Mermaid diagrams, charts, HTML pages and artifacts, documents, slide decks and spreadsheets. This matches the listing's summary, which says that the plugin brings "Greenhouse's style on other visuals" in addition to the workflows that appear as pages.

One status note accompanies the listing: it states that Greenhouse MCP is in open beta. MCP stands for Model Context Protocol, and a user's MCP access determines which of the plugin's skills are unlocked for that user.